**The avoid list in the `<frontend_aesthetics>` prompt**

Anthropic's `<frontend_aesthetics>` snippet is a sample system prompt that encourages better frontend design from Claude models such as Claude Opus 4.5 and Claude Opus 4.6. Alongside its positive direction, it spells out four things to stay away from:

```text
Avoid generic AI-generated aesthetics:
- Overused font families (Inter, Roboto, Arial, system fonts)
- Clichéd color schemes (particularly purple gradients on white backgrounds)
- Predictable layouts and component patterns
- Cookie-cutter design that lacks context-specific character
```